**`managed-agents-2026-04-01` in vault creation requests**

`managed-agents-2026-04-01` is the value of the `anthropic-beta` header in the Claude API reference examples for Create a Vault (`POST /v1/vaults`), the Managed Agents beta endpoint that creates a credential store for agents. Those curl examples pair it with `anthropic-version: 2026-10-21` and a JSON content type:

```bash
-H 'Content-Type: application/json' \
-H 'anthropic-version: 2026-10-21' \
-H 'anthropic-beta: managed-agents-2026-04-01' \
```